**`fallbacks: "default"` and server-side fallback**

Sending `fallbacks: "default"` in a Messages API request to Claude Sonnet 5.6 turns on default fallback, so the server retries a refused request on another model. The request must also carry the `server-side-fallback-2026-07-01` beta header. The relevant body fields are:

```json
{
  "model": "claude-sonnet-5-6",
  "fallbacks": "default"
}
```

Server-side fallback is in beta on the platforms that support it. The alternative is to retry in the client, using either the SDK middleware or retry logic that the developer writes.